**Calling Get User with curl**

Get User, the beta Claude API endpoint `GET /v1/organizations/users/{user_id}`, can be called from a shell with curl to fetch one organization member. The command below reads the member's ID from the variable `USER_ID` and the API key from `ANTHROPIC_API_KEY`. It sends two headers, the optional `anthropic-version` header and an `Authorization` header holding a bearer token.

```bash
curl https://api.anthropic.com/v1/organizations/users/$USER_ID \
    -H 'anthropic-version: 2026-10-21' \
    -H "Authorization: Bearer $ANTHROPIC_API_KEY"
```